A newly promoted tech lead at a logistics startup finds that much of his week goes to routine team work: morning status updates, reviewing pull requests, recording design choices, handling outages, and keeping docs current. He would like one add-on that helps across all of it, and his team has not yet hooked any of its tools up to an assistant.

The Engineering plugin for Claude Cowork fits that range. It streamlines engineering workflows in five areas: standups, code review, architecture decisions, incident response, and technical documentation. It works with a team's existing tools or standalone, so he can begin before connecting anything. He adds the plugin with its Add button and then uses the skills it ships with, such as `/incident-response` for outages and `/standup` for status updates.